**The Claude Science uninstaller won't run on Windows**

A running copy of the Claude Science desktop app blocks its own uninstaller on Windows, and closing the window leaves the app running. Stop it with **Quit Claude Science** from the right-click menu of its notification-area icon. Two removal routes then work, and neither deletes your data, though the closed app can't be downloaded for a reinstall. One is **Apps > Installed apps** in Windows **Settings**; the other is the terminal command `claude-science uninstall`.